**Continue with Claude in Team organizations and under admin-managed sign-in**

In a Claude Team organization, the **Continue with Claude** dialog box (the beta sign-up offer for people adding your connector) depends on the person's part in the rollout. Whoever adds the connector for the whole organization isn't shown it. Members are shown it when they first connect. Separately, Claude leaves the dialog box out when an admin manages how members sign in to your connector.